Get Service Account Workspace Member is a Claude API endpoint that retrieves a service account's membership in a workspace. It is called with `GET /v1/organizations/workspaces/{workspace_id}/service_accounts/{service_account_id}`, where the two placeholders identify the workspace and the service account. Authentication requires an OAuth access token carrying the `org:admin` scope. Admin API keys are not accepted on this endpoint, so a request has to present the OAuth token.